An operations director at a regional insurer keeps hearing from his board that software which acts on its own is still a lab experiment and not worth planning around. He wants a published statement he can set against that view.

Anthropic's The 2026 State of AI Agents Report makes that statement in its opening. It says that "over the past several months, AI agents have moved from experimental technology to infrastructure that enterprises use in production." In other words, Anthropic's claim, at the time of the report, was that companies were running agents as part of their working systems rather than only testing them.

When he brings this to the board, the accurate framing is that it is Anthropic's assessment, made in a report built on a survey of over 500 US technical leaders conducted with the research firm Material, and that it describes the months leading up to publication.